Compute, files and designs remain within the user's own infrastructure, the Binder Gauntlet guide says, when Claude Code and the open-source design and prediction tools share one GPU machine. Nothing else is required. On that machine Claude Code handles each stage of binder design, from picking the target site and running the tools through reading results and applying checks to writing the report. Anthropic's guide for the `binder-gauntlet` skill labels this arrangement Route A.